**How do I stop files from one Claude Managed Agents session showing up in the next on my own infrastructure?**

Use the sandbox-per-session pattern. In it, a poller claims sessions from the queue and launches a fresh sandbox for every session it claims, so each one starts with a fresh filesystem. The alternative, running sessions in process, puts tool calls in one shared working directory.

Sandbox per session is the pattern to pick whenever you want stronger isolation. Besides the clean filesystem, it suits resource limits and network controls applied per session. Both the `ant` CLI worker and the SDK workers (Python, TypeScript, Go) support it, and a Helm chart exists for Kubernetes deployments. Self-hosted workers for Managed Agents are in beta.